Reviews of a garden-design assistant on the Claude API keep using the word "sluggish", though the total time per layout is within the developer's target. What users dislike is staring at nothing.

Three levers address what a person sees while waiting:

1. Stream user-facing requests, so reading starts at the first visible output.
2. Fill the thinking phase, using the `display` field on the thinking configuration or a status line from the app.
3. Act on long tool inputs as they stream, using eager input streaming on user-defined tools. The input can arrive as invalid JSON, and early actions should be ones that can be undone.

All three change the felt length of the wait more than its real length. None is exempt from testing: the developer runs the eval for each, exactly as for any other latency lever.